**Moving human review in Claude Managed Agents from a streaming loop to webhooks. How much gets rewritten?**

Only the trigger changes. The data-tool handlers, meaning your host-side functions that run when the agent calls a custom tool, are identical to those of the streaming version. In production you register a webhook for `session.status_idled`. Its handler queues the case for a reviewer and later POSTs the `user.custom_tool_result` event, and the session resumes. In the Python SDK the result is sent like this, where `custom_tool_use_id` is the ID of the agent's `agent.custom_tool_use` event and `result` is, for example, `{"human_decision": "reject"}`:

```python
client.beta.sessions.events.send(
    session_id=session.id,
    events=[
        {
            "type": "user.custom_tool_result",
            "custom_tool_use_id": custom_tool_use_id,
            "content": [{"type": "text", "text": json.dumps(result)}],
        }
    ],
)
```